**Q: Where does the server URL go for Claude Enterprise Inference hooks? The page warns that prompts aren't being inspected.**

That warning means no endpoint has been saved yet. Until one is, **Enforce verdicts** remains off and carries a **Requires endpoint** badge, and no prompts reach your AI security server, the service that returns allow or deny verdicts.

On the Inference hooks settings page in claude.ai (breadcrumb **Data and privacy / Inference hooks**), click **Configure**. The **Set up endpoint** dialog box opens with an **Endpoint URL** field, which accepts only `https://` URLs. Enter the address that receives verdict requests and click **Next** to save it. Afterward the **Configure** button reads **Edit**. Inspection still needs **Enforce verdicts** turned on.